Should a bigger model working lightly or a smaller model working hard handle a given job? Hannah, a finance analyst reviewing her company's AI spending, faces that question and has no common yardstick for the two setups.

Anthropic's on-demand webinar "Building with the Claude 5.5 Family" teaches comparing models by cost per task, that is, what it costs to finish one piece of work. The comparison it covers specifically includes a larger model at lower effort against a smaller model at higher effort. Effort is set in levels, and effort levels are also among the ways the webinar shows to bring cost per task down. The session deals with Claude Opus 5.5 and Claude Sonnet 5.5, which Anthropic calls a faster, lower-cost complement to Opus 5.5. Hannah can use cost per task to put both setups on the same scale.